**A busy week and a quiet week at the Research Desk**

The weekly memo prompt of the Research Desk (`research-desk/prompts/memo_task.md` in Anthropic's anthropics/cwc-workshops repository, sample code for a Claude Managed Agents workshop) asks for different amounts of work depending on what has been filed. In every run, the agent goes through each watchlist company and checks whether a new 10-K (annual report) or 10-Q (quarterly report) has been filed since the desk wrote its note on that company.

**When companies have filed.** The agent does a focused update for each company with a new filing: it refreshes the numbers and risk changes and updates that company's memory note. If there are many such companies, the agent is told to limit itself to the three most significant. The memo covers three subjects:

- which companies filed since the last memo and what changed
- the two or three themes moving across the watchlist
- which existing desk notes are now stale and should be refreshed next

**When nothing has filed.** The closing line of the prompt handles this case: "If nothing on the watchlist has filed since the desk's notes were written, say so in the memo and keep it short." A memo is still produced, and it reports the absence of new filings briefly.

**What stays the same.** The delivery instructions apply to both kinds of week. The memo is written to the session output file `/mnt/session/outputs/weekly-memo.md` and also to the desk memory at `/memos/<today>-weekly.md`, and the agent's final reply is the memo itself.